Tenants report leaks and broken heaters to a building-maintenance bot. To be safe, its developer attaches the tool definitions to every call. The opening call succeeds and each follow-up gets a 400 error. Setting `"tools": null` on follow-ups changes nothing.

The bot uses message threads, a Claude API beta (header `message-threads-2026-08-12`) in which a create request stores the conversation and continue requests add only new messages. `system` and `tools` are create-only fields. A continue request that contains either key is rejected with a 400 error, and `null` counts as containing it. The key has to be absent from the request body.

Nothing is lost by omitting them, since the thread keeps the values it was created with. Any `cache_control` breakpoints on the system prompt or tools also go on the create request alone. The SDK thread helper drops both fields from continue requests automatically.